**Q: How do I make the Postgres database behind Claude apps gateway refuse unencrypted connections on RDS?**

Set it on the server through a DB parameter group. The Claude apps gateway AWS example creates a group for the `postgres16` family and sets `rds.force_ssl` to 1, which makes the Postgres server reject plaintext connections:

```bash
PG_VERSION=16
PG_FAMILY="postgres${PG_VERSION}"
aws rds create-db-parameter-group --db-parameter-group-name claude-gateway-db \
  --db-parameter-group-family "$PG_FAMILY" \
  --description "Claude gateway - require TLS on every connection"
aws rds modify-db-parameter-group --db-parameter-group-name claude-gateway-db \
  --parameters "ParameterName=rds.force_ssl,ParameterValue=1,ApplyMethod=immediate"
```

Create the group before the database, then pass `--db-parameter-group-name claude-gateway-db` to `aws rds create-db-instance` so the Amazon RDS for PostgreSQL instance uses it. On the client side, the gateway's connection string ends in `sslmode=verify-full`.